A supervising attorney with ten minutes before a meeting needs to judge how far she can lean on an AI-drafted policy fix.

The Policy Redraft Memo produced by the `policy-redraft` skill, in the regulatory-legal plugin of Anthropic's claude-for-legal repository, starts with a reviewer note covering five items. Sources says whether the CourtListener research connector verified the citations or was not connected, in which case they come from training knowledge and need verifying before anyone relies on them. Read lists which policy sections were reviewed and what wasn't read. Flagged for your judgment counts the items marked `[review]` inline, or says none. Currency states whether the rule's status was verified, against what and when, or is unverified. Before relying lists the steps to take first, such as confirming the approved policy version and getting the policy owner's review.